Event type strings for sessions in Claude Managed Agents (beta) are built as `{domain}.{action}`: a domain, a dot, then an action. In `user.message` the domain is `user` and the action is `message`. In `session.status_idle` the domain is `session` and the action is `status_idle`. The types `system.message`, `agent.message` and `session.error` follow the same convention.